A site reliability engineer at an online retailer spends much of her day working with Claude and wants to know whether she can reach her team's alerting and on-call system from there. She also wants to know who runs the integration before she relies on it.

The Claude marketplace has a listing called PagerDuty that fits her question. Its description reads: "Official PagerDuty-hosted MCP: Manage incidents, services and on-call schedules." That line settles both of her points. The listing presents the connector as official and as hosted by PagerDuty, and it names three areas of work: incidents, services and on-call schedules.

To use it, she opens the PagerDuty page in the Claude marketplace and selects "Add to Claude", a link that opens in a new tab.